**How a request to halt a Claude Design migration appears in the Compliance API**

A member can ask to halt a running migration that publishes Claude Design projects as claude.ai artifacts. Doing so does not cut off projects that are in the middle of being published. It only keeps the migration from starting on any more. The Claude Compliance API logs such a request as an activity of type `design_systems_migration_stop_requested`, which can be selected from the feed by type:

```
GET /v1/compliance/activities?activity_types[]=design_systems_migration_stop_requested
```